**Correcting a bad argument after a failed tool call**

"Rooms can't be booked at 2 a.m. Use a 24-hour clock, such as 14 for 2 p.m." A booking tool might send this text after Claude passes the hour 2 for an afternoon meeting, where 14 was expected. The fault lies in an argument that Claude chose, so Claude can change the argument and call the tool again. This is the kind of MCP (Model Context Protocol) tool failure that Claude can fix itself, and its error message should spell out the correction.